**Our organization can already use MCP tunnels in Claude Enterprise. Is supplying our own certificates a separate thing whose availability I have to look up?**

No separate lookup is needed. Your own certificates have the same availability as MCP tunnels, so the availability of MCP tunnels in Claude Enterprise answers the question for both.

"Your own certificates" means that you create the certificate authority (CA) and, optionally, the server certificate for the tunnel stack's proxy. What you do need to arrange is a person with the Owner or Primary Owner role, who adds the CA in claude.ai, and a connect token for the stack.